Cove, a visual AI workspace, gave its two Claude models separate jobs. Claude 3.5 Sonnet interpreted user input and determined how to respond, edited and manipulated items in the workspace, and generated new content there. When a user started a new project, for example, Sonnet analyzed the request and determined the initial cards, content and other visual elements needed. Claude 3 Haiku provided contextual suggestions as users worked and generated low-latency responses for dynamic interface updates, such as suggesting relevant columns while a user edited a table.